Rafael has two Claude Code sessions working together, one writing a parser and the other testing it. They trade many messages in quick succession, some nearly identical, and he finds that long back-and-forth exchanges run into a limit even though he intends them.

Claude Code 2.1.361, released January 6, 2027, added a setting named `crossSessionLoopGuard`, with a matching `/config` option. It lets long exchanges, bursts and repeats of messages between a user's own sessions through. Rafael opens `/config` and changes the option there.

When he later moves the same pair of jobs to a cloud environment, a second addition from that release applies: `CLAUDE_CODE_CROSS_SESSION_LOOP_GUARD` changes the limit on long exchanges between sessions in a cloud environment. The setting covers long exchanges, bursts and repeats, while `CLAUDE_CODE_CROSS_SESSION_LOOP_GUARD` was described for the limit on long exchanges.